**Debugging order for an agent that started giving up**

A data-cleanup agent on Claude Opus 5.5 used to run to completion, and after a recent change it declines jobs or stops partway. The developer is tempted to adjust effort or other request parameters. If that change introduced a loop-wide token allowance, those experiments should wait: increase the allowance first and observe whether the refusals and early stops go away. The setting to enlarge is `task_budget.total` inside `output_config`, part of the Messages API task budgets beta (`task-budgets-2026-03-13`).